**Revealing member names in a smart report**

A viewer of a Claude Enterprise smart report can uncover member names and session IDs with a control inside the report, and every such unveil is recorded in a log. Until the viewer uses that control, drilldowns keep the placeholder "User." The control appears only when an Owner or Primary Owner has switched on the "Allow attribution to individual users" toggle in Organization settings > Capabilities.